An engineering manager notices that her team spends much of its time adapting an older system to the quirks of each language model it plugs in. She is curious how a company that planned for models from day one describes its approach. Osman Ramadan, co-founder of Agemo, spoke about this for CodeWords, the company's Claude-powered workflow automation platform. "We built the environment for LLMs from the beginning, considering them as stakeholders in our infrastructure," he said in Anthropic's case study, referring to large language models. He also stated the benefit that Agemo sees: "This enables us to focus on increasing intelligence rather than model-specific plumbing."